**Counting expired connect tokens on a Claude Enterprise MCP tunnel**

*Our tunnel has 6 connect tokens, 4 of them long expired and none revoked. How many count against the cap, 2 or 6?*

All 6. Expiry ends a token's usefulness, but it doesn't release the slot. A token counts toward the tunnel's maximum until it's revoked.

Each MCP tunnel in Claude Enterprise allows 20 connect tokens, the credentials that let a tunnel client connect and receive requests, and 20 setup tokens, which let the setup component add, view, and revoke the tunnel's certificate authorities. The same counting rule covers both kinds. In your case 14 connect token slots are free, and revoking the 4 expired tokens would raise that to 18.